"The schedule says it's on, so it must be working," a developer at a car-wash franchise tells the regional manager, who hasn't received a supplies report in four days. His only monitoring is a glance at the job's state.

State alone can mislead. In self-hosted Claude Managed Agents, a scheduled deployment, which starts sessions on a schedule, can remain active while its runs report an error. The schedule carries on, and each run fails until someone fixes that error.

When sessions stop starting, the scheduled deployment's runs are the first thing to check. For an active deployment, the job is to fix the error that the runs report. Paused and archived deployments need other fixes: the creator resolves the error and unpauses a paused one, and an archived one is replaced by another with an active agent.